**Case study: handing a Python prototype of a Claude beta to three web teams**

An engineer evaluated context editing, a Claude API feature offered as a beta under the name `context-management-2025-06-27`. Betas are capabilities that are not yet part of the standard API, and a request reaches them through the `anthropic-beta` header or an SDK's `betas` parameter. The prototype used the Claude Python SDK:

```python
client = Anthropic()

response = client.beta.messages.create(
    model="claude-opus-5-6",
    max_tokens=1024,
    messages=[{"role": "user", "content": "Hello, Claude"}],
    betas=["context-management-2025-06-27"],
)
```

Two details make this a beta call. It goes through `client.beta.messages.create`, and it names the feature in the `betas` list. No header appears in the code, because the SDK sends `anthropic-beta` itself.

Three teams then asked how to reproduce the setup. The TypeScript team learned that their namespace is also `client.beta`, with names given as `betas: ["context-management-2025-06-27"]`. The Ruby team received the identical answer, since Ruby shares that spelling. The PHP team needed `$client->beta` as the entry point and `betas: ['context-management-2025-06-27']` for the name.

One team expected to add a second beta later, so the handoff included the two-name forms, with placeholders: `betas=["feature1", "feature2"]` in Python, `betas: ["feature1", "feature2"]` in TypeScript and Ruby, and `betas: ['feature1', 'feature2']` in PHP.

The handoff closed with the terms that apply to any Claude beta. The feature is experimental, so a breaking change may arrive with notice, and deprecation or removal is possible. Rate limits or pricing may be different, and some regions may not have it.